An application that calls the Claude API often, keeps its tool schemas the same, rarely edits its system prompt and sends many requests with similar context is a good fit for prompt caching. One that needs content kept for the long term is not what the feature was designed for. Cached content lives 5 minutes by default, with each use renewing that window, or 1 hour for an additional cost.